A Bundle that appears in lists and reads normally through the Claude Tag API (beta, Claude Enterprise only) may still reject every edit to its contents with a `400`. If the error code is `bundle_on_call`, the target of the request is the on-call Bundle, the one claude.ai attached during an on-call setup. Its instructions, repositories, plugins, credentials, and domain entries can't be changed through the API.